**Q: I'm new to protocol writing and working from the NIH/FDA template that ships with Anthropic's clinical-trial-protocol skill. Where do I explain what investigators must do when something unexpected puts participants at risk?**

That goes in Section 8.4.2, "Unanticipated Problem Reporting". The template is bundled with the clinical-trial-protocol skill in the anthropics/healthcare GitHub repository, and this subsection addresses investigators' responsibilities for reporting unanticipated problems (UPs). In the template's example definition, a UP is an incident, experience, or outcome that is unexpected, is related or possibly related to participation in the research, and suggests a greater risk of harm than was previously known or recognized. The instruction asks you to describe the UP reporting procedures, including timeframes.